Universal links of the form `https://claude.ai/code/...` reach the same Code routes that the Claude mobile apps for iOS and Android handle through the `claude://` URL scheme. Where such a link opens depends on the device. If the Claude app is installed, the operating system opens the app. If it isn't installed, the link opens in the browser. Claude Code access is required on the account.